The telemetry collector at a wind-farm operator is a Rust service, and its author wants Claude to explain turbine fault codes without hand-writing HTTP requests. Anthropic's Rust SDK for the Claude API covers this case. The SDK is in beta, and it ships on crates.io under the crate name `anthropic`.

Setup takes two Cargo commands run in the project folder:

```bash
cargo add anthropic
cargo add tokio --features macros,rt-multi-thread
```

The first line pulls in the SDK. The second adds `tokio`, the async runtime, with the `macros` and `rt-multi-thread` features turned on. The runtime matters because a Messages API call from the Rust SDK is awaited inside an async `main` marked `#[tokio::main]`. Anthropic's client SDKs come with streaming, retries and error handling built in, so the collector's author does not have to write those parts by hand.